A brewery group added a second Claude Enterprise organization for its distribution arm, under the same parent organization as the first. The developer's member-directory script, unchanged since last year, still lists only brewery staff.

This is how an Enterprise Admin API key behaves. Most scopes, the permissions selected on a key, act only on the organization where the key was created. The script uses `read:members` on a key made in the brewery organization, so the distribution arm's members are out of its reach. To list them with that scope, the primary owner creates a key in the distribution organization.

Just three kinds of scope can go further: Compliance API scopes, the group scopes (`read:rbac_groups` and `write:rbac_groups`), and the audit scope `read:org_audit`. Each has its own conditions; for example, a new `read:org_audit` key still reaches only the organization it is created in.